**Q: I work on health system integrations. How does a doctor's food referral actually move through Mid-Ohio Food Collective's system?**

It runs through FreshTrak Health, the platform behind the Mid-Ohio Farmacy program. Providers at partner health systems screen patients for food insecurity and refer them to Mid-Ohio Food Collective, with a link to the patient's electronic health record. According to Anthropic's case study, the Food Collective's team used Claude to build the integration that handles what follows. It carries the referral into FreshTrak, the food bank's pantry software, enrolls the patient, and records every Farmacy visit. It then sends the outcome back to the care team, so information travels from clinic to pantry and back.